**Q: Our sales-to-CS handoffs are a mess. How is Valence approaching that with Claude?**

As of Anthropic's November 2026 Claude Tag guide for startups, Valence was working to make that handoff more seamless. Sameer Bansal, principal AI engineer at Valence, described the flow: "When a deal closes, Tag builds the handoff from the deal history, calls and contract: who’s who, what was promised, what’s customized, and what’s still open. Customer success then reviews it before their kickoff." Tag here means Claude Tag, which puts Claude in Slack channels. Valence was also setting Claude up to brief the team before every quarterly business review, covering customer health, open deals, blockers and next steps.